**Embedding model input limits and Contextual Embeddings**

Contextual Embeddings prepend a Claude-written description to each chunk, so the text sent to the embedding model is longer than the bare chunk. The Claude Cookbook contextual retrieval guide (September 13, 2024) warns that some embedding models have fixed input token limits. If performance gets worse after the technique is applied, the contextualized chunks may be getting truncated. The suggested response is to consider an embedding model with a larger context window.